# Case study: a team's shared project after the move to Claude Desktop on 3P

A marketing team on Claude Enterprise worked from one shared project that Priya had created, holding the team's writing guidelines and reference documents. The company then moved to Claude Desktop on 3P, the Claude desktop app running on a third-party inference provider.

When team members ran the import from claude.ai, the project didn't show up for anyone but Priya. The import carries only a user's own chats, projects, and project instructions, so a project has to be imported by whoever created it. Priya already had a local project with the same name, and the wizard offered "Merge into existing" or "Keep separate." She also had to review and accept the imported instructions before they took effect.

Her import still didn't give colleagues access. Projects in Claude Desktop on 3P live on each user's computer, and users can't share chats or projects with each other. There is no claude.ai web app or mobile app to fall back on either, since Claude runs only in the desktop app on macOS and Windows (Linux is in beta).

The team followed the recommended replacement:

- **Guidelines and reference material** were packaged as a skill and distributed to everyone. A plugin works for this too.
- **Shared files** stayed in the file sharing tool the team already used. A repository serves equally well.

To know what to upload there, members learned where output lands. Claude writes artifacts and scheduled-task results to `~/Claude/` in the user's home directory. In Cowork sessions, files that Claude creates in a project are saved in that project's folders.